`org_cowork_otlp_settings_updated` (object name `OrgCoworkOtlpSettingsUpdated`) is an activity in the Claude Compliance API feed at `GET /v1/compliance/activities`. It records that the organization's Cowork OpenTelemetry monitoring export settings were updated. Four settings have an optional before-and-after pair of fields: `previous_otlp_endpoint` and `new_otlp_endpoint`, `previous_otlp_protocol` and `new_otlp_protocol`, `previous_otlp_resource_attributes` and `new_otlp_resource_attributes`, and `previous_otlp_content_capture` and `new_otlp_content_capture`. Export headers are covered by a single optional field, `otlp_headers_change`.